# Questions and Answers: The User's Own Words in a Skill

**Where does a skill for Claude quote what users say?**
Anthropic's "The Complete Guide to Building Skills for Claude" shows quoted user wording in two parts of SKILL.md, the skill's main file. One is the `description` field in the YAML frontmatter, and the other is the Examples section of the Markdown body.

**What is a trigger phrase?**
It is wording from a user that signals the skill should be used. The guide's sample labeled "includes trigger phrases" describes a skill that manages Linear project workflows, including sprint planning, task creation and status tracking. Its trigger clause reads: Use when user mentions "sprint", "Linear tasks", "project planning", or asks to "create tickets".

**Do triggers replace a statement of what the skill does?**
No, because a description must include both. The sample praised for a "clear value proposition" first presents an end-to-end customer onboarding workflow for PayFlow that handles account creation, payment setup and subscription management. Only afterward does it list "onboard new customer", "set up subscription" and "create PayFlow account".

**How does the Examples section use a quoted request?**
Each entry in the recommended template covers a common scenario in a "User says / Actions / Result" format:

```markdown
### Example 1: [common scenario]
User says: "Set up a new marketing campaign"

Actions:
1. Fetch existing campaigns via MCP
2. Create new campaign with provided parameters

Result: Campaign created with confirmation link
```

**Does the Troubleshooting section follow the same format?**
It has its own. An entry there is headed by a common error message and supplies a "Cause", meaning why the error happens, and a "Solution", meaning how to fix it.